# Planning notes: four project policies mapped to Claude Code hooks

A team lists four rules it wants Claude Code to enforce and matches each to a hook event and the output that event understands.

**Policy 1: no database writes.** `PreToolUse` decides in `hookSpecificOutput`, where `permissionDecision` may be allow, deny, ask, or defer:

```json
{
  "hookSpecificOutput": {
    "hookEventName": "PreToolUse",
    "permissionDecision": "deny",
    "permissionDecisionReason": "Database writes are not allowed"
  }
}
```

A `PermissionRequest` hook couldn't reuse this shape, since it decides with `decision.behavior`, which is allow or deny.

**Policy 2: let the model try again after certain denials.** `PermissionDenied` can tell the model that a retry of the denied tool call is permitted. The team records the exception that Claude Code ignores the flag for no-verdict denials.

```json
{
  "hookSpecificOutput": {
    "hookEventName": "PermissionDenied",
    "retry": true
  }
}
```

**Policy 3: reject badly named tasks.** A `TaskCreated` hook cancels the task with exit code 2 or `decision: "block"`, and the message goes back to Claude. Sending `continue: false` would have no effect on this event.

**Policy 4: control worktree locations.** As a command hook, `WorktreeCreate` writes the path to stdout. As an HTTP hook, it returns `hookSpecificOutput.worktreePath`. A failed hook or an absent path means no worktree is created. The cleanup side, `WorktreeRemove`, communicates by exit code alone: JSON is thrown away, and any non-zero code fails the removal if the directory is still there afterward.